**Get Work Item: accepted credentials**

The Claude API's beta Get Work Item endpoint, `GET /v1/environments/{environment_id}/work/{work_id}`, authenticates with a Claude API key. Two other credentials are rejected: the environment key and the `secret` that belongs to the work item itself. Callers on Claude Platform on AWS, or on Claude Models on Google Cloud (Anthropic managed), use that platform's credentials in place of the Claude API key.